A fieldwork coordinator ends a project with material gathered on several different platforms and saved in mixed formats. He wants to analyze it together without being limited by where each piece was recorded. Quillit, Civicom's Claude-powered tool for qualitative market researchers, can accommodate the combination of all types of research data, regardless of the platform used to capture it, according to Anthropic's case study. One Quillit client quoted there described the experience: "Once oriented, Quillit is very easy to use. I like the ability to segment responses in an easy way and with a single file. I like that it will accommodate multiple file types."